Hannah analyzes survey data in Python, and her helper file `utils.py` keeps crashing on odd inputs. She wants the shortest possible script that has Claude look for the crashes and repair them unattended.

The Python Claude Agent SDK does this in one short file. It needs Python 3.10+, the `claude-agent-sdk` package and `ANTHROPIC_API_KEY` set in her shell. The script imports `query`, `ClaudeAgentOptions`, `AssistantMessage` and `ResultMessage`, loops over `query` with `async for` inside `async def main()`, and starts with `asyncio.run(main())`.

```python
import asyncio
from claude_agent_sdk import query, ClaudeAgentOptions, AssistantMessage, ResultMessage


async def main():
    async for message in query(
        prompt="Review utils.py for bugs that would cause crashes. Fix any issues you find.",
        options=ClaudeAgentOptions(
            allowed_tools=["Read", "Glob"],
            permission_mode="acceptEdits",
        ),
    ):
        if isinstance(message, AssistantMessage):
            for block in message.content:
                if hasattr(block, "text"):
                    print(block.text)
        elif isinstance(message, ResultMessage):
            print(f"Done: {message.subtype}")


asyncio.run(main())
```

`allowed_tools` auto-approves the `Read` and `Glob` tools, and `permission_mode="acceptEdits"` auto-approves file edits.